**I've been treating all logins and all `claude_user_settings_updated` events as account-level in our Compliance API ingestion. Correct?**

Not quite, on both counts. In the Activity Feed, account-level activities belong to a member's account, have a `null` `organization_id`, and are recorded only for members on domains that the parent organization has verified.

SSO sign-in activities (`sso_login_*`) are not among them. The sign-in types on that list are `magic_link_login_succeeded` and `social_login_succeeded`.

For `claude_user_settings_updated`, check the field on each entry. When it has an `organization_id`, the activity belongs to that organization and the account-level rules do not apply to it.